A developer at a property management firm is building an assistant that fills in maintenance request forms on the web. He wants it to identify the form's fields and buttons by what they are, and then act on a specific one later without working out pixel positions.

The browser toolset in the Claude Platform's beta Messages API has a tool for this, `read_page`, with the input type `BetaBrowserReadPageInput`. It returns a structured accessibility tree of the page, or of the subtree rooted at the element named in `ref`. Elements in the tree carry references such as [ref_7], and later actions can use those references as targets:

```json
{ "type": "ref", "ref": "ref_7" }
```

A reference is scoped to the tab that produced it, and it becomes stale after navigation or a major re-render.